`git status` is a check Claude Code can run on its own in auto mode before a command that would discard uncommitted work, such as `git reset --hard` or `rm -rf`. It shows the classifier model whether staged, modified, or untracked work is present. Untracked files are reported even when the repository's git configuration sets `status.showUntrackedFiles=no`. Under server-side classifier review, `git reset --hard` can be blocked on a clean working tree; after the block, the classifier can see the clean status and allow Claude's retry.